To save effort, Felix drafts a single helper for his project in Anthropic's Agent SDK workshop (anthropics/agent-sdk-workshop). It is supposed to gather background, verify claims, write summaries and handle whatever else comes up. He calls it "general assistant."

The workshop's design advice points the other way. Sub-agents, the specialists that a main agent delegates to, work best when each has a focused role with a single responsibility. "Researcher" and "fact-checker" are given as good examples. An "assistant that does everything" is named as a bad one, since a helper with that scope amounts to a second main agent. Felix drops the catch-all and plans narrow roles in its place: a researcher to gather material and a fact-checker to verify it.